# Event table: when a ZDR integration on Claude Platform has to act

Platforms that offer zero data retention (ZDR) to their customers ("end customers") can match them against Anthropic's eligibility list and then mark each eligible customer's user profile by setting `efs_edc_20261119` in `policy_attestations`. The list has versions, each with an ID that starts with `elst_`. Anthropic publishes a new version whenever it adds or removes companies, and it can retire a version too.

| Event | Action |
| --- | --- |
| You want to know whether the list changed | Repeat the first request of the list's API download and compare the ID it gives with your stored ID. |
| The two IDs differ | Download the new file and use it for end customers who have no mark yet. |
| A version is published or retired | Leave existing marks alone. They aren't changed, and they don't need to be sent again. |
| A mark request names a retired version | Expect a `400` error. Match the customer against the newest version and mark them with its ID. |
| A customer needs a replacement user profile | Mark the new profile, and only then send its ID on requests. |
| You first serve a customer with ZDR on Claude Opus 5.6 on or after February 1, 2027 | The customer must be eligible at that moment. |

The replacement row should be rare. An end customer's user profile isn't supposed to change, and where a change can't be avoided, keep it to no more than one in any 30-day period.

Replacement and retirement can also interact. A new profile needs a mark of its own, so reusing an `elst_` ID that has since been retired produces the `400` error, even though the mark made earlier with that ID is unaffected.